**Q: How many questions per turn in the product-legal cold-start interview? Do subparts count?**

A: The limit is 2-3 per turn, and subparts count. The cold-start-interview skill in the product-legal plugin, part of Anthropic's claude-for-legal repository, defines the limit in terms of answerable prompts, so one question with 5 subparts is treated as 5 questions and exceeds it.

The skill gives Claude a practical test: can the user answer without scrolling? If the questions don't fit on one screen, there are too many. It also tells Claude to prefer structured tap-through questions where possible, because those require neither scrolling nor typing.